**Decision guide: weighing user research evidence**

These cases come from the synthesize-research skill in the product-management plugin of Anthropic's knowledge-work-plugins GitHub repository. Qualitative evidence here means interviews and observation, and quantitative evidence means surveys and analytics.

**If you do not yet know what is happening or why,** begin with qualitative methods, which generate hypotheses. This is the first step of the skill's qual-quant feedback loop.

**If you have hypotheses but no sense of scale,** move to the second step, where surveys and analytics show how much and how many.

**If a quantitative result is unexpected,** take the third step, a qualitative deep-dive to understand it.

**If quantitative and qualitative sources disagree,** treat the gap as signal rather than error. The skill gives Claude three checks to run: whether the sources measured different populations, whether survey preferences differ from behavior seen in analytics, and whether the quantitative question captured what it was thought to capture. Picking one source is not the answer. The disagreement should be reported honestly and investigated further.

**If you must rate evidence strength for an opportunity,** meaning how confident you are in the finding, apply two orderings. Multiple sources outrank a single source, and behavioral data outranks stated preferences.

**If you are deciding how to divide users into personas,** which are profiles of user groups, divide by behavior. The skill warns against demographic personas defined by age, gender or location, on the grounds that behavior is the better predictor of product needs.

**If the persona list keeps growing,** cut it back. The skill names 3-5 as the sweet spot and says that a larger set is not actionable.